A company building an internal HR chatbot sends its Claude API traffic through a gateway. One developer wants a terminal command to go to that gateway's host, and he has been rewriting URLs in `curl` scripts to do it.

The Anthropic CLI, `ant`, has a global `--base-url` flag that overrides the API host. He adds it to the command with the host he wants, shown here with a made-up address:

```sh
ant models list --base-url https://gateway.example.com --format json
```

The environment variable `ANTHROPIC_BASE_URL` also overrides the host. From `ant` 2.17.0, a request made with `--profile <name>`, which selects a stored login profile, ignores that variable. The flag can point at Anthropic's own host as well, written as `--base-url https://api.anthropic.com`.